**Surely Auto mode still stops for confirmation on something like deleting a repository?**

Don't count on it. In Claude Desktop 19.39161.1 or later on third-party inference, a task running in Auto mode can call the local GitHub connector's write tools with no prompt, and that includes the irreversible ones such as `merge_pull_request` and `delete_repository`. Admins who want to keep the prompt have to configure the handling of write tools in Auto mode before devices update to that version. If Claude needs no write access at all, setting `readOnly` to `true` in the connector's `managedMcpServers` entry starts the server with read tools only, so the write tools are never registered.